The ic-memo skill, which drafts private equity investment committee memos in Anthropic's anthropics/financial-services repository, includes an instruction on handling gaps in the information. It reads: "Ask for missing inputs rather than making assumptions on deal terms or returns". Claude is thus told to request the absent information instead of filling it in with an assumption.